A media group on Claude Enterprise runs a newspaper, a radio network and a podcast studio as separate organizations under one parent organization. Its group-wide activity report shows only the newspaper, and the developer is looking for a setting that widens the existing credential.

The cause is how Compliance Access Keys for the Compliance API are scoped. A key's access is set when the key is created, and a new key covers one organization unless it is created at admin.claude.com. This one was made in claude.ai for the newspaper, so it can access that organization only.

To report on all three, the group creates a new key for the parent organization at admin.claude.com, since a parent key can access every organization beneath it. Compliance Access Keys are available only to organizations that are part of a Claude Enterprise tenant, which the group is.